A batch changes who retries after a schema compilation error in Claude structured outputs. A request with a JSON output schema can fail before Claude runs, either with a 429 `rate_limit_error` (code `schema_compilation_rate_limit_exceeded`) or with a 529 `overloaded_error`. When that request belongs to a batch, the Claude API performs the retries itself. It continues to retry the request until the batch expires, and expiry is the point at which retrying ends.